# Comparing `voyage-2` and `voyage-code-2`

Voyage AI is Anthropic's preferred provider of text embeddings, the numeric vectors used to measure how related two texts are. The Claude Cookbooks embeddings guide names two models that Voyage recommends.

| | `voyage-2` | `voyage-code-2` |
| --- | --- | --- |
| Context length | 4000 | 16000 |
| Embedding dimension | 1024 | 1536 |
| Orientation | Base (generalist) | Code retrieval |

**Purpose.** In the guide's description, `voyage-2` is Voyage's latest base model and has the best retrieval quality. It is said to reach state-of-the-art performance across domains while retaining high efficiency. `voyage-code-2` is optimized for retrieving code, where the guide claims it is 17% better than alternatives, and it is also described as state of the art on general-purpose corpora.

**Input size and speed.** With a context length of 16000 against 4000, `voyage-code-2` has four times the context length, which allows more flexible usage. The cost of this is a slightly higher latency than `voyage-2`.

**Vector size.** Each `voyage-2` embedding holds 1024 numbers, while a `voyage-code-2` embedding holds 1536.

**Models not yet released.** Alongside these two, the guide listed four specialized models marked "coming soon": `voyage-finance-2`, `voyage-law-2`, `voyage-multilingual-2` and `voyage-healthcare-2`. It gave no context lengths or dimensions for them, so they cannot be placed in the table above.